`modernize-status`, a command in the Code Modernization plugin, works in four numbered steps. First comes an inventory: it checks `analysis/$system/` and `modernized/$system*/` (`$system` being the system's name) and builds a table with one row per stage, giving each artifact's presence and modification time. Second, it flags stale artifacts, meaning those older than something they derive from. Third, it runs a secrets hygiene check. Fourth, it ends with a verdict on where the work stands and what to run next.